**Q: A backend server running the Claude Agent SDK needs to pick up conversations created under a different organization. Do we just ask them for an API key?**

A key is the last of three options. Continuing another organization's conversation in the Claude Agent SDK or Claude Code can return a 403 error, and you need a credential from the organization it came from. Choose by where the code runs:

- **A workload, such as your server or a CI job:** use that organization's Workload Identity Federation settings.
- **Your own machine:** sign in to that organization.
- **No sign-in or federation settings for that organization:** use one of its Developer API keys.

Before any of these, unset keys or tokens from other organizations, since they can override your other credentials.